`resources.github_repository.authorization_token_wo_version` is a number in the Anthropic Terraform provider's `anthropic_beta_deployment` resource that accompanies the write-only GitHub token `authorization_token_wo`. Terraform never stores that token, so it cannot tell when the value changes. The version should be set to any number and changed whenever the token changes. Such a change sends the configured token to the API in place, while the number itself is not sent to the API.

```terraform
authorization_token_wo         = "<github-token>"
authorization_token_wo_version = 1
```